Pelanor's FinOps platform, which uses Claude to analyze cloud spending, delivers cost insights in seconds that previously took weeks of analysis, according to Anthropic's case study. The platform also supports cost attribution, the assignment of spending to whatever caused it, at a fine level of detail: it can attribute costs down to individual customers, individual features and individual code changes.